Effort and thinking settings can seem to vanish under server-side fallback, the Claude API beta that retries a refused request on another model. When the fallback model doesn't support the value it receives, that model's default is used and no error is returned. The answer then looks as though the setting was ignored. Fix it by setting the field on the `fallbacks` entry for that model.